**Side-channel columns in eval results**

Side-channel columns hold the measurements that an eval for a Claude-powered app takes in addition to quality, with latency, cost and output tokens as examples. Two rules apply to them. The chosen metrics are recorded on every case, whichever method grades quality: a programmatic check, a pairwise comparison, a pointwise rubric or a human spot-check. They also stay separate, sitting beside the quality score instead of being folded into it.